A mobile developer at a small studio remembers trying an automated check on his changes and waiting so long for results that he lost his train of thought. Before asking his team to try it again, he wants a realistic number for the wait.

The tool he tried was Anthropic's Code Review, then in research preview, when reviews took about 20 minutes. According to Anthropic, now that Code Review is generally available to Claude Team and Enterprise organizations, most reviews finish in 6 to 10 minutes. Anthropic summarizes the change as about 3x faster. The figure describes most reviews rather than all of them, so he can tell his team to expect 6 to 10 minutes in the typical case, without treating 10 minutes as a guaranteed ceiling.